`get_profit_and_loss` is the Xero tool that the tax-season-organizer skill, in Anthropic's small-business plugin, tells Claude to call in quarterly mode. The period requested runs from January 1 through the last day of the most recently completed quarter. From the result Claude captures three figures: total income, total expenses and net profit. The skill's Connector Query Guide warns that each tool name in its Xero quarterly instructions should be confirmed before the first live run.